**Q: The PR review crew found bugs in observe mode, but the check is green and I see no suggested changes. Where did the fixes go?**

Both things are expected in observe mode of the claude-quickstarts pull request review crew. Its check stays green whatever it finds, and even a run that stopped early or reached its cap passes, with a warning on the run. By default it offers no fixes in this mode: no suggested change, no branch and no stacked pull request. The comment still lists each finding, and the fixes and their tests are in the run's artifact. To have fixes offered while you are still observing, set this in `crew.toml`:

```toml
[review]
offer_fixes = true
```